**Does Anthropic actually use Code Review on its own code?**

Yes. Anthropic said in its October 15, 2026 announcement that it runs Code Review, the Claude Code feature for reviewing pull requests, on pull requests at Anthropic. According to the company, this internal use shows it where reviews slow down its own engineers. Anthropic described that as one of its inputs for the general availability release, alongside feedback from outside teams that had used Code Review during the research preview.